# How to write a PowerShell status line script for Claude Desktop on 3P

On Windows, Claude Desktop on third-party (3P) 4.4212.0 or later can run a `.ps1` script and show its first non-empty output line above the message box, once the `sessionStatusLine` key points at the script.

**1. Target the right shell.** The script is run by Windows PowerShell. PowerShell 7 is not used.

**2. Set UTF-8 output in the first statement.** Otherwise characters outside ASCII can appear as "�" or "?". Save the `.ps1` file as UTF-8 with BOM.

**3. Read the session data.** It arrives as one line of JSON. After `ConvertFrom-Json`, fields such as `$session.model.display_name` are available.

**4. Build colors from the escape character and print with `Write-Output`.**

```powershell
[Console]::OutputEncoding = New-Object Text.UTF8Encoding $false

$line = [Console]::In.ReadLine()
$session = $line | ConvertFrom-Json

$esc = [char]27
$yellow = $esc + '[33m'
$reset = $esc + '[0m'
$full = ([string][char]0x25A0) * 8
$empty = ([string][char]0x25A1) * 2
$bar = $yellow + $full + $reset + $empty
Write-Output ($bar + ' ' + $yellow + '82%' + $reset + ' of $500 used this month')
```

The output is `■■■■■■■■□□ 82% of $500 used this month`, with the filled squares and the percentage in yellow. The numbers here are fixed, so replace them with your own budget data.

**5. Check the execution policy.** Where Group Policy allows only signed scripts, sign the script with a certificate that each device trusts and add that certificate to the Trusted Publishers store on each device. Where Group Policy turns scripts off, switch to a `.cmd` or `.exe` file. A `.cmd` or `.bat` script has its own encoding rule: `chcp 65001 >nul` goes right after `@echo off`, and the file is saved as UTF-8 without BOM.